`configs` with `enabled: true` switches on the gated members `javascript_exec` and `file_upload` in the beta browser toolset of Anthropic's TypeScript SDK. Your driver class, `MyBrowser` here, must implement both. Pass a `confirm` approval callable too; it may be async and return `Promise<boolean>`. `file_upload` additionally needs a `filePolicy`, which you add to these options. `askUser()` and `urlPolicy` are your own. Enable `javascript_exec` only when egress rules limit outbound connections to the hosts the task needs.

```typescript
import type { BetaConfirmContext } from "@anthropic-ai/sdk/helpers/beta/toolsets";

const GATED = new Set(["javascript_exec", "file_upload"]);

const shown = (value: unknown): string =>
  JSON.stringify(value, null, 2).replace(
    /[^\n\x20-\x7e]/g,
    (match) => `\\u${match.charCodeAt(0).toString(16).padStart(4, "0")}`
  );

const makeConfirm = () => async (ctx: BetaConfirmContext): Promise<boolean> => {
  if (!GATED.has(ctx.member)) {
    return true;
  }
  const where = ctx.tabURL ? shown(ctx.tabURL) : "a tab with no URL";
  return askUser(`Allow ${ctx.member} on ${where}?\n${shown(ctx.input)}`);
};

const browser = new MyBrowser(backend, {
  configs: { javascript_exec: { enabled: true }, file_upload: { enabled: true } },
  confirm: makeConfirm(),
  urlPolicy
});
```